**How often do I have to check signatures on MCP tunnel releases, and why is it on me at all?**

Check before every install and every upgrade of a Claude Enterprise MCP tunnel. Anthropic's release workflow signs three artifacts: the Helm chart, the `tunnel-gateway` image (the proxy) and the `tunnel-client` image. The tools that deploy them don't look at those signatures, though. Helm, Argo CD and Docker all skip the check, so it happens only when you run it.

Use cosign 3 or later to verify signatures and provenance, with the chart version and digests taken from the MCP tunnel releases page. Images that you build yourself for a forward proxy have no Anthropic signature, so the check covers the published artifacts only.